An organization with an existing Anthropic commitment can put that commitment toward a legal work platform sold through the Claude Marketplace. The platform is Legora, which is powered by Claude. Applying a commitment is an option for organizations that already hold one, and Legora's listing directs organizations to contact the team to find the purchasing path that is right for them.